# Self-check quiz: four scenarios in Sign in with Claude

All four scenarios concern Sign in with Claude, which is in beta and can change. A pushed authorization request (PAR) is a call in which the back end sends the sign-in values to `auth.claude.com` and gets back a `request_uri`.

**1. The call to `/v1/oauth/par` returns an error. Where should the browser go?**

It should not be sent to Claude. The redirect happens only after a successful push. Each click of the sign-in button triggers its own push, and the resulting `state`, `nonce`, code verifier, and `request_uri` go into that user's session.

**2. The callback has arrived after a pushed request. The browser never carried `state` outward, so which values does the back end work with?**

The ones it saved at push time. The stored `state`, `nonce`, and code verifier serve Step 2 (check `state` and `iss`), Step 3 (exchange the code), and Step 4 (validate the ID token).

**3. A NextAuth.js v4 app now sends its own token request, and sign-ins still succeed. Is the ID token's signature being verified?**

Not by the library. NextAuth.js v4 drops the Step 2 and Step 4 checks, signature check included, once its token request is replaced. Other libraries might behave likewise. The app must then confirm `state` and `iss` and validate the ID token in its own code.

**4. An app wants a refresh token. What changes before the user approves anything?**

Two things. In the app's settings, **Offline access** is switched on under the **Permissions** tab. In Step 1, `offline_access` joins the `scope` value. The approval page then asks whether the app may keep this access without the user signing in again.